Bag-of-words models and simple pattern matching are what traditional machine learning approaches often rely on to classify text. Some ticket routing rules turn on meaning, though: the team states the conditions under which a ticket belongs to a class, rather than supplying examples of that class. Applying the underlying rule in that situation is where Claude excels, so classification rules based on semantic understanding are a key indicator for using Claude to route support tickets.